**My product shots keep having weird hands: cut-off wrists, a shoe hovering in the air. Does the QuickDesign skill suggest fixes short of rewriting the whole prompt?**

It offers three small tweaks for banana edits, meaning image edits made with Nano Banana. For a severed wrist on a held object, switch to a two-hand pose such as "both hands cradling the X"; the skill says banana handles two-hand grips far more reliably than partially occluded single hands. For a floating prop, add explicit contact verbs, as in "palm wrapped around the heel, fingers gripping the toe". For six fingers or an extra hand, add a guard clause: "exactly five fingers per hand, no extra digits, anatomically correct hands and wrists."